**Three places to edit for a token report on every question**

Producing a line like `Turn: 595 output tokens, 99 for thinking` from a Python Claude API tool loop takes edits in three spots of the function that answers a question. Reset the counts before the loop starts. Update them directly after each request returns, ahead of the `stop_reason` check, so the last response is included. Print after the loop ends. In Anthropic's example that function is `ask()`, `send()` makes the API request, and the counters are named `output` and `thinking`.

```python
output = thinking = 0            # before `while True:`

# directly after `response = send()`:
output += response.usage.output_tokens
if details := response.usage.output_tokens_details:
    thinking += details.thinking_tokens

# after the loop:
print(f"Turn: {output} output tokens, {thinking} for thinking")
```